A delivery-tracking assistant puts the current time and the customer's name at the top of its system prompt. Prompt caching is enabled on the Claude API, with a breakpoint marking the end of the prefix to be cached, but the savings have not appeared.

The time and the name are dynamic content, and they sit above the breakpoint. Move them into the user turn so that everything above the breakpoint stays static from call to call.

Two other situations call for no such repair. If usage figures show the cache already reading well, it needs nothing. And if the same company sends overnight work through the Batch API and sees misses among concurrent batch requests, those misses are not cache breakers, so they are no evidence that something in the prompt is spoiling the prefix.